**Deciding whether an existing vendor needs a new NDA**

A business team proposes a new engagement with a current vendor, and counsel has to decide between signing a new non-disclosure agreement (NDA) and proceeding under the terms already in place. Anthropic's Legal Productivity Plugin answers this by gathering the vendor's existing agreements from connected systems: NDAs, master services agreements (MSAs) and data processing agreements (DPAs), along with expiration dates and key terms. The command that does this is `/vendor-check [vendor name]`, and the plugin's own example fills in the name like this:

```
/vendor-check Acme Corp
```